`env` values in Claude Code are stored as plain text in the settings file, and they reach every subprocess Claude Code starts. Two kinds of secret have dedicated settings to use instead. API credentials belong with `apiKeyHelper`. An OTLP (OpenTelemetry export) bearer token that rotates belongs with `otelHeadersHelper`. Keep both facts about `env`, plain-text storage and subprocess exposure, in mind before adding a variable to it.